Flagging and collecting are separate steps for credentials in Claude Managed Agents onboarding. Flagging happens during agent configuration: as soon as the design makes a credential relevant, the user is told about it. Collecting happens once, at session setup, where a session is a single run of the agent. For example, a suggested GitHub MCP server comes with a note about the credential it implies, and nothing is gathered at that moment.